`zsh: permission denied: /Users/you/.zshrc` and `bash: /home/you/.bashrc: Permission denied` can appear while you add `~/.local/bin` to your PATH for Claude Code. Either one means that you can't write to the shell configuration file named in the message. To find out who owns that file, list it in your terminal, substituting the file from your error for `~/.zshrc`:

```bash
ls -l ~/.zshrc
```

The owner is the third field of the output.